Asking about campaigns, offers, landers or traffic sources in plain language, running a report and breaking it down, managing automation rules, and optimizing paid-traffic campaigns are the tasks that one Claude marketplace listing says a user can carry out by talking to Claude. That listing belongs to Voluum, the performance-marketing tracking and analytics platform, and it sums up the approach with the phrase "all in natural language."